No `sudo` is needed for Claude Desktop to set up an SSH session, which runs Claude Code on a remote machine. Desktop installs and starts Claude Code and a helper program as the account that it logs in with, so that account's rights on the machine, `sudo` rules among them, deserve an administrator's review. On Linux and macOS the helper is called `server`. By default, every user that Desktop logs in as gets both programs under `~/.claude/remote/`.